Four screenwriters meet on Zoom every morning and want to type in the same scene at the same moment, sometimes in the same sentence, while one of them sketches a storyboard. Their technical producer needs an approach made for edits that overlap.

CRDT sync is the pattern that the Zoom plugin's Collaborative Apps guide, in Anthropic's knowledge-work-plugins repository, recommends here. The guide labels it conflict-free and says it is best for concurrent editing of text and drawings, naming text editors and whiteboards as its typical uses. The technology is Y.js plus WebRTC. The producer should plan for extra effort, since the guide rates CRDT sync as high complexity, above server relay (medium) and SDK messaging (low). The shared script and the storyboard match the two cases it is listed for.